A workspace's creation time determines whether its data might leave AWS infrastructure on Claude Platform on AWS. If the workspace dates from before September 18, 2026, 00:00 UTC, request processing, data storage and inference might happen outside AWS. Otherwise, Anthropic handles API requests, inference and stored content such as prompts, outputs, files, Skills and batches on AWS infrastructure. Older and newer workspaces alike can see subservices change with no notice.